A colleague sends Priyanka a line in chat to get a Claude Code add-on. She pastes it into a fresh terminal window and gets `zsh: no such file or directory: /plugin`. Her deskmate, who uses Bash, tries the same thing and sees `bash: /plugin: No such file or directory`.

Both errors have one cause: `/plugin ...` was typed at a shell prompt, and the shell reported that no file named `/plugin` exists. It is a Claude Code command and works inside a session. They start one:

```shell
claude
```

At the Claude Code prompt, they type the same command:

```text
/plugin install <plugin>@<marketplace>
```

To stay in the shell and skip the session, they can run `claude plugin install <plugin>@<marketplace>` instead. In either form, `<marketplace>` is the catalog that the plugin comes from.